Redlining provider contracts, meaning marking up and merging the edits each side proposes, proved too complex for a collection of separate agent tools, according to Fred Turner, CEO of the health insurer Curative. The arrangement that worked best gave the model a single tool, run Python, and let it handle every redline through a docx library. Turner's verdict was "It works beautifully." Curative drew from this the advice to begin with one general tool, a lesson learned while building Gwen, its contracting agent that runs mostly on Claude Opus.